Locally, Sofia's repository pre-approves her test commands and runs a formatter automatically after edits. In her Claude Code project neither setting takes effect.

Both behaviors come from `.claude/settings.json`: permission rules in one case and hooks in the other. In Claude Code Projects (public beta), a cloud thread, the cloud session for one task, does not apply a repository's permission rules and does not run its hooks.

Her options differ by setting:

- **Permission rules**: approve tool calls inside the thread, or run the thread as a Remote Control session.
- **Hooks**: run the thread as a Remote Control session.

With Remote Control, Claude runs the thread on her own machine. Since Sofia needs the formatter hook, she runs those threads as Remote Control sessions.